One Java codebase powers a sports-news digest in two deployments: one calls the Claude API directly with a Claude 4.6 model, and the other runs on Vertex. Both need Claude to look up recent match reports online, and the developer hoped a single tool class would serve both.

Web search is non-beta in the Java SDK, used through `client.messages()`, but the class depends on the model and platform. `WebSearchTool20260318`, from `com.anthropic.models.messages`, is a variant with dynamic filtering for Claude 4.6 and later models, Fable and Mythos included. It suits the direct deployment.

`WebSearchTool20250305` is the class to use in three cases: older models, Vertex, and Foundry deployments hosted on Azure. The digest's Vertex deployment falls in that group, so the code chooses the class per deployment.